"Mined is not confirmed" is a guardrail in the `onboarding` skill of Claude for Manufacturing. It tells Claude to treat every value read from a file as inferred until the user says yes to it in the step it routes to, and to show it labelled that way with the file named: "three shifts, 07:00 / 15:00 / 23:00 (inferred, from Fairview-shift-calendar-2026.txt)". The reason given is that a bare value reads as settled. The production-day boundary is asked directly in Step 4 regardless, because a calendar shows when shifts start, not which day the 23:00 shift's output belongs to.